Whether an application needs profiles at all is the first thing to settle, and Claude Platform answers it on the `how-user-profiles-work` page. After that, SDK code to create a profile and attribute requests is under `attribute-requests`, while updating and deleting are under `manage-profiles`. Cloud platform rules are on `platforms`, and customer eligibility for zero data retention is on `check-eligibility`. All five are linked from the User Profiles entry page, `https://platform.claude.com/docs/en/manage-claude/user-profiles.md`.